**Q: Does modernize-assess in the code-modernization plugin look at how a system runs in production, or only at source code?**

It can do both. The command, part of the code-modernization plugin for Claude Code, has an optional step called the production runtime overlay. When telemetry exists, such as an APM MCP server, batch logs or runtime exports you can supply, Claude is told to gather p50, p95 and p99 figures for the key jobs or routes. It then tags each functional domain with its wall-clock cost and its p99/p50 variance, and includes a small Runtime Profile table. If there is no telemetry, the assessment states that and moves on, with "no telemetry available" standing in for the Production Runtime Profile.